**Trying to size the ops effort. What would my team own day to day with self-hosted Claude Managed Agents?**

Your team would own the whole deployment. A deployment consists of one or more servers, the database they use, and your sandboxes, which are the isolated workspaces where agent tools run. It lives on your infrastructure, either a cloud account or an on-premise data center.

Plan for three kinds of work: running those components, securing them, and installing each release yourself. The model is the piece that runs elsewhere, at Anthropic or at a provider that you choose. If your only goal is running tools on your infrastructure, self-hosted sandboxes leave the service with Anthropic.